Fourteen separate findings come back when a privacy counsel at a retailer reviews a quarter's backlog, and reading them one after another makes it hard to see a pattern. For a result this size, the `policy-monitor` skill of the privacy-legal plugin in Anthropic's claude-for-legal repository tells Claude to offer a dashboard. The trigger is a sweep that surfaces more than about 10 drift findings, meaning places where practice and the privacy policy have diverged, or a request from the user at any time. Claude is to shape the offer for this output: counts by surface (policy clause, PIA, DPA, triage), counts by severity, and a sortable grid of findings that shows each one's source artifact and recommended remediation. The general rules sit in the plugin's CLAUDE.md under `## Outputs → Dashboard offer for data-heavy outputs`.